**Q: My engineering MCP server needs mesh files as input, exposes a big nested set of tools, and should be findable by other teams. Which MCP groups touch those problems?**

The Scientific Computing Interest Group of the Model Context Protocol (MCP) community lists a related working group (WG) for each of the three. The File Uploads WG is related because input datasets, mesh and geometry files, and other large files must be considered. The Progressive Disclosure WG is related because scientific servers often expose large, hierarchical tool surfaces, which motivates organizing tools in something beyond flat lists. The Registry WG is related because publishing and discovering servers for shared scientific software and datasets intersects with registry metadata.